The Environments Work endpoints are what a self-hosted sandbox worker is built against on Claude Models on Google Cloud (Anthropic managed). Self-hosted sandboxes are a beta feature on this Anthropic-operated platform, and the worker must be code that the developer writes. Two ready-made routes are closed: the `ant beta:worker` command is not supported, and the worker helpers in the SDKs are not supported either.